The codebase's idiom determines the shape of an eval runner for a Claude-powered app, the code that runs the app on test inputs and grades the outputs. A script, a test file or anything else that fits the repo is acceptable, and it should stay simple. Where a `scripts/` directory is full of Click CLIs, the runner becomes one of them. Where everything is pytest, it is written as a pytest test.